`ClaudeRunnersBelowFloor`, the Prometheus alert for a fixed fleet that loses runners in a Claude Code self-hosted environment, has a blind spot: it still counts a runner that can't poll. Runners are the processes that execute cloud sessions on your hosts. Keep the sample alerts `ClaudeRunnerPollStale` and `ClaudeRunnerPollErrors` loaded alongside it so that polling trouble is reported. Self-hosted environments are in public beta on Team and Enterprise plans.